Hooks in Claude Code are shell commands that fire on Claude Code events. One useful example is a `Stop` hook that sends a desktop notification, which pings you the moment a long task is done. Claude writes the script and wires it up when you ask:

```
add a Stop hook that sends a desktop notification when you finish
```